**Before telling everyone to try again**

Ingrid, an operations manager who also administers OneLogin for her retail company, has corrected the email mapping for Claude and run a full re-sync. A company-wide "please log in again" message is drafted, but she wants to know that it will work.

For an SSO/SCIM email mismatch on a Claude Enterprise plan or a Console organization using SCIM provisioning, verification starts in OneLogin's provisioning activity log. Ingrid checks it for errors and confirms that the updated email values appear. For a sample of provisioned people, she confirms that the email in the log matches the format that single sign-on (SSO) sends, since Claude matches logins to seats by exact email. Only then does she ask an affected person to clear browser cookies for claude.ai and log in via SSO. She also confirms that people aren't creating free accounts.